Searching, navigating and retrieving trusted Autodesk help content are the actions that AI tools gain through one server listed on the Claude marketplace. That access is read-only, and the listing also calls it secure. The interface described this way is the Autodesk Product Help MCP Server, which powers the Autodesk Product Help plugin.